**How can I tell that Claude wants to run my tool?**

*I get a message back from `client.messages.create` in Python. How do I know it's a tool request, and where are the arguments?*

Look at the stop reason first, then search the content blocks. The Claude Cookbook's Wolfram Alpha recipe (April 3, 2024) does it this way:

```python
if message.stop_reason == "tool_use":
    tool_use = next(block for block in message.content if block.type == "tool_use")
    tool_name = tool_use.name
    tool_input = tool_use.input
```

The recipe treats a `stop_reason` of `"tool_use"` as the sign that Claude is requesting a tool. `next(...)` picks the first block of type `tool_use`, skipping any text block ahead of it. From that block the code reads `name` (which tool), `input` (the arguments) and `id`, which it later sends as `tool_use_id` alongside the result.